**What does an `io.modelcontextprotocol/` key in skill metadata mean?**

That prefix is reserved. An Agent Skill's `SKILL.md` frontmatter can contain a `metadata` object, for example `{ "version": "2.1.0" }`. The Model Context Protocol (MCP) Skills Extension proposal (SEP-2640, Final status, created 2026-04-23) sets aside keys in that object that begin with `io.modelcontextprotocol/` for metadata defined by MCP extensions.

As accepted, the Skills Extension defined no keys of its own under the prefix. If your client or server meets such a key and does not recognize it, it SHOULD ignore the key. Skill authors should pick other names for their own metadata, since the prefix belongs to MCP extensions. Later protocol changes are recorded in the current MCP specification, not in the finalized proposal.